Marek's university department has a Claude Enterprise organization, and many staff members take Claude Academy courses. His report shows just 20 records, although he knows far more people have signed up.

He is reading only the first page from List Academy Enrollments, the beta Claude API endpoint at `GET /v1/organizations/academy/enrollments`, where `limit` defaults to 20. A successful (200) response has two top-level fields. `data` is the array of enrollment objects, and `next_page` is a token, or null. Marek passes that token as the `page` query parameter to fetch the next batch:

```bash
curl "https://api.anthropic.com/v1/organizations/academy/enrollments?page=$NEXT_PAGE" \
    -H 'anthropic-version: 2026-10-21' \
    -H "Authorization: Bearer $ANTHROPIC_API_KEY"
```

He can also raise `limit` as high as 1000. The call needs an Admin API key with the `read:academy` scope. It isn't available to Claude Platform (Claude Console) organizations or to organizations with HIPAA readiness enabled.